Security posture events are the changes recorded on the Security posture page in claude.ai Organization settings, readable by security tools once the Compliance API is enabled. Two uses are alerting and normalization. A team can build alerts that fire on risky changes, and it can map the events to the Open Cybersecurity Schema Framework (OCSF) to normalize them.